`skills/triage/references/test-failures.md` is a file in Anthropic's On-Call Kit (the GitHub repository anthropics/oncall-kit, a reference implementation that puts Claude in a team's incident channel). It is a worked example of a triage reference for CI test failures. Everything in it, including incident IDs such as INC-101 and counts such as "seen 3×", is labeled fictional example content that a team should replace. Real reference files with the same structure are drafted from the team's own incident history by the Mine phase of `oncall-setup`.